Unmatched requests in Claude Tag are those that fit no domain entry (allow or block rule) and no Bundle credential at any precedence level. In an Anthropic-hosted environment, Agent Proxy refuses such a request when some allow entry, at whatever level, limits its host to certain methods or paths. An entry for `*` does not count, and neither does one limited only by port. For every other host, the request goes through only if the environment's network access setting allows it. Domain entries are managed with the Claude Tag API, a beta for Claude Enterprise organizations only.